Seeing only five `tool_reference` entries after a broad search of a large tool catalog is expected on the Claude API, since each search returns at most 5 matches by default. Claude can narrow the result to a single tool or widen it as far as 10,000 by including an integer in the input it sends to the tool search tool. The field for that integer is `limit`:

```json
{"pattern": "weather", "limit": 1}
```